**Using spreadsheets in an organization with ZDR for Claude Code**

Having zero data retention (ZDR) for Claude Code doesn't block an organization from Claude's built-in spreadsheet: it can be used in chat and Cowork. Two cautions apply. Zero data retention does not cover the spreadsheet, so availability shouldn't be read as coverage, and it can't be used from Claude Code at all. The spreadsheet is Claude Sheets, a beta product for trackers, budgets, plans, and models that people and Claude edit together.